In Anthropic's anthropics/financial-services repository, the initiating-coverage skill marks four charts as mandatory for an equity research initiation report. `chart_03` shows revenue by product as a stacked area chart, and `chart_04` shows revenue by geography as a stacked bar chart. `chart_28` is a heatmap of DCF (discounted cash flow) sensitivity, and `chart_32` is the valuation football field. The skill checks for all four at the end of Task 4, Chart Generation, and again in the input verification for Task 5, Report Assembly.